Of 2,500 stored procedures, 1,850 turned out to be dead code that no workload had touched in years, objects a manual team would still have translated. Claude retired them after Caylent Accelerate's initial read of the estate exposed them. The estate was a SQL Server installation more than ten years old, spread over five database clusters and bound for Amazon Aurora PostgreSQL. It belonged to the software company Arborgold, whose migration became the flagship engagement, and one of the first, for Caylent's Accelerate system.